**What does the CEO summary action in the email-agent demo actually send to the AI? I want to tweak the layout and the headings.**

The "Summarize CEO Weekly Updates" action (anthropics/claude-agent-sdk-demos, TypeScript) first orders the emails it found by `received_at`, newest first. Each email becomes a "## Week N (date)" block holding its subject and body, and `---` separators join the blocks:

```typescript
emails.sort((a, b) => new Date(b.received_at).getTime() - new Date(a.received_at).getTime());

const emailContent = emails.map((e, idx) => {
  const date = new Date(e.received_at).toLocaleDateString();
  return `## Week ${emails.length - idx} (${date})\nSubject: ${e.subject}\n\n${e.body_text}`;
}).join("\n\n---\n\n");
```

The newest email comes first and carries the highest week number. The prompt places this text after a request for five sections: Key Strategic Initiatives, Important Decisions, Company Performance, Team Updates, and Action Items for Leadership. Edit that numbered list to change the headings.